# Practice problems: Terraform-managed buckets for EFS

These exercises assume an Amazon S3 bucket created with Terraform as customer-owned storage for Enterprise Frontier Safeguards (EFS, in beta), with workspaces configured in the Claude Console.

**1. Order these tasks for a bucket you no longer want:** (a) remove Anthropic's access, (b) take the bucket off each workspace, (c) keep it while it shows **Draining**.

*Answer:* b, c, a. Access is always the last thing to go.

**2. A team wants to end copies of Transcripts and Safety Cases but keep Sealed Safety Data flowing to the bucket. Which of those tasks apply?**

*Answer:* None. On the workspace's Data retention page, they choose **Not copied to your storage** under **Safety Case and Transcript storage** and stop there. The bucket still receives Sealed Safety Data, so they neither delete the storage destination nor remove the IAM roles.

**3. During access removal, Terraform prints warnings about `-target`. Should you abort?**

*Answer:* No, those warnings are expected. What matters is the plan: type `yes` only when each listed resource is an `aws_iam_role` or an `aws_iam_role_policy`.

**4. Where does the removal command come from, and how is it run?**

*Answer:* It is in the header of the bucket's Terraform file. Run it from the folder holding that file, with the region and values used at setup. It removes just the roles and their policies, which preserves your data.

**5. Where should a replacement bucket's Terraform file go?**

*Answer:* In a new folder of its own. The CloudFormation equivalent is a separate stack, because repointing the existing stack at a new bucket cuts Anthropic off from the old bucket while it still holds your data.